Long tool loops on the Claude API accumulate bulky results, and trimming them has side effects. Any edit breaks the cache from the edited point, and on models that run the preserved thinking check, a client-side change to earlier turns invalidates the thinking that follows. Trimming gains nothing for short loops and hurts when the removed material is still required. Where it does fit, prune client-side at natural boundaries on models without that check, or use the server-side options: context editing or compaction.